A site reliability engineer already sends telemetry about his organization's Claude usage to the team's monitoring dashboards. The security group now wants to start retrieving session transcripts, and he asks whether he must switch off his pipeline or set up new servers for them.

He has to do neither. His pipeline exports OpenTelemetry data, and Anthropic said on August 11, 2026 that organizations already exporting OpenTelemetry data can keep it running. Claude's Compliance API, whose session endpoints return server-hosted transcripts of Claude Cowork and Claude Code sessions, can work alongside that export with no infrastructure required on the organization's side. The engineer leaves his OpenTelemetry export as it is, while the security group queries the Compliance API's session endpoints for the transcripts.